File operations that Claude asks for during an editing session are carried out in the developer's environment, because the tool behind them is client-side. Requests to `/v1/messages` that include this tool are eligible for zero data retention. The eligibility is not unconditional, since restrictions apply to Covered Models. The tool with this data handling status is the text editor tool, Anthropic's tool for letting Claude view and modify text files.